Tools for cropping and zooming are the recommended fix when Claude Fable 5.1 overlooks detail in charts or other dense images. They let the model work in repeated steps: it analyzes the image, crops to a region of interest, visually verifies what it sees there, and goes around again as needed. Claude Fable 5.1 does its best work on complex visual inputs when this iterative process is available to it. The tools can come from a container that holds the raw images, or from an image-cropping tool alone.